**Memory still in use after a remote Claude Code task ends**

When Claude Desktop runs Claude Code on a remote machine over SSH, a session whose work is done can keep occupying memory on that machine. To get the memory back, make sure Desktop is connected to the remote machine and then archive the session. If you would rather not archive old sessions one at a time, Desktop can do it automatically once you turn on the setting named **Archive inactive sessions**.